Once Anthropic has approved a user profile for your whole application under Enterprise Frontier Safeguards (EFS) on Claude Platform, its ID has to travel with your traffic. Two details matter. The requests go through the workspace with EFS on, and the ID is sent on each one of them, not just the first. The place for the ID is a header named `anthropic-user-profile-id`.

```
anthropic-user-profile-id: <ID of the approved profile>
```